Scan Changes, the option of the beta Claude Security plugin for Claude Code that analyzes a pull request, a single commit or a branch's changes for vulnerabilities, can be run in two settings. One is CI (continuous integration). The other is the developer's local environment, before the code is committed.